**If my self-hosted Claude Managed Agents server stored a 6 MiB MCP result, the model has read all 6 MiB, right?**

Not necessarily. Storing a result and showing it to the model are two different things. A self-hosted Claude Managed Agents server stores up to 8 MiB of the result from a Model Context Protocol (MCP) tool, so your 6 MiB result is within the maximum. Long results are shortened, however, and the model might read only part of what was stored. Don't count on the agent having seen every line of a result that size. The 8 MiB figure is also the refusal threshold: a larger response is refused, and the model reads an error instead. To store less, lower `mcp.max_result_bytes` in the MCP server settings.